**Shift log: moving risk detection email to a new mail server**

These notes come from an operator of a self-hosted Claude Managed Agents server on Kubernetes. Risk detection, which emails about new high-risk sessions that a daily check finds, had to send through a different mail server.

**09:10.** I pulled the server log, where settings errors appear. The `check-mail` command shows the mail ones too.

```bash
kubectl -n cma-server logs -l anthropic.com/role=server --tail=-1 --prefix
```

**09:15.** The log had a line containing `lookup`. That text, like `i/o timeout` and `connection refused`, means checking `mail.host` and `mail.port` and confirming that our server can reach them directly. The host name had a typo. I fixed it and restarted the server, as every settings fix requires.

**09:40.** While editing, I had added `mail.username`, and the log now read `mail.username is set and the mail password is not`. The two options are to set `CMA_MAIL__PASSWORD` or to remove `mail.username`. This mail account signs in, so I set the variable. The opposite mistake, a variable with no username, is fixed by setting `mail.username` or removing the variable.

**10:05.** The next message was `the server offers no sign-in form this sender can use`. That fix lives on the mail server, so I asked its owners to turn on `PLAIN` or `LOGIN` sign-in. They enabled `LOGIN`.

**10:50.** The log showed `the server answered 535`, which calls for fixing `mail.username` or the password. I had pasted the old account's password. I corrected `CMA_MAIL__PASSWORD`, restarted once more, and the test email arrived.